Stopping credentials from being exfiltrated after a host is compromised is the aim of the strongest service authentication control Anthropic describes for AI agents. The method is to tie authentication material to hardware identity and to root each call from one service to another in attested hardware, with no exception for traffic between production services. Anthropic's guide "Zero Trust for AI agents" names this capability hardware-bound credentials with attested issuance and assigns it to Advanced, the highest of its three tiers.